Before approving a nightly automated code review, an engineering manager named Darnell asks for the most it could cost in a month.

The job is `scheduled_review.py`, the Python script from the Claude Cookbook's scheduled repository reviewer on the Claude Agent SDK. Its budget is a runaway backstop, split in two the same way as its turn caps. The baseline review, which starts cold with no prior session, runs under `FIRST_RUN_BUDGET_USD`. Every follow-up, which resumes the previous session, runs under `FOLLOW_UP_BUDGET_USD`.

The schedule multiplies the follow-up cap, so that is the one Darnell uses. At the script's defaults, a nightly job's worst month is about 30 × $0.50 = $15, plus the occasional cold rebuild of the baseline. That is a ceiling rather than a forecast: the recipe's recorded runs cost a few cents each.